I think a competitor might be copying us, but I'm honestly not sure whether it's a trademark thing, a copyright thing or something else. Does the IP Legal plugin for Claude help sort that out?

The `infringement-triage` skill is built for that question. It looks at possible infringement across four areas: trademark, copyright, patent and trade secret. One of its stated uses is assessing whether someone is infringing your IP. Expect a flag list that sets out the factors cutting each way, for and against infringement. The skill does not deliver a finding, so it will not declare that your competitor has infringed.